**Q: Claude Code Desktop is unavailable for my team. Claude Enterprise with CMEK. Permanent, or fixable?**

Fixable. With customer-managed encryption keys (CMEK), Claude Enterprise leaves Claude Code Desktop off by default, and an owner can turn it on for local sessions. The switch is on the Claude Code page under **Organization settings** in claude.ai, at claude.ai/admin-settings/claude-code. If you aren't an owner, send that address to someone who is.

Code Review is a different case. It is off in a CMEK organization and doesn't run on pull requests, so don't expect automated reviews to come back once Desktop is enabled. Claude Code on the web also stays off: members can't start new sessions there even if an owner turns the product on.